**Design note: reading Claude Platform spans in an internal dashboard**

*Goal.* Build a dashboard over the OpenTelemetry traces that Claude Platform produces.

*Data model.* A Claude Platform trace consists of spans. Every span is named, has attributes, and may be the parent or the child of another span. The dashboard should store the name, the attributes and the parent link, so that the hierarchy can be rebuilt when someone opens a trace. Flattening spans into unrelated rows would discard the parent-child relationships.

*Content.* Claude Platform's OpenTelemetry support has content modes, and limits apply to them. The team should record which mode it uses and account for the limits when designing views.

*Token panels.* The OpenTelemetry support also comes with rules for token counting. Any panel that totals tokens should be written to follow those rules.

*Rate limit context.* To show limits beside the trace data, the dashboard can call the Rate Limits API. Its report endpoints cover the organization and individual workspaces, and filters are available on them.

*Usage and cost context.* One proposal was to pull from `usage_report` and `cost_report`. Those endpoints are the legacy Usage & Cost Reports, they are absent from the SDKs, and they are curl-only. Adopting them would give the dashboard a dependency on legacy endpoints and a curl step outside its SDK code, so the proposal needs that cost weighed before approval.